A junior regulatory lawyer is looking at a list of open policy shortfalls and wonders how to get from "this policy falls short" to revised wording. She is also nervous that a tool might overwrite the live policy file.

The status report produced under the gap-surfacer skill, in the regulatory-legal plugin of Anthropic's claude-for-legal repository, names the next step for each open gap:

```
/regulatory-legal:policy-redraft
```

That command produces a marked-up policy redraft carrying `[verify]` tags, along with a change summary. The report states the limit plainly: "It's a proposal for the policy owner's review — not a direct edit to source documents." So she can run the command for an open gap and hand the markup and summary to whoever owns the policy. The original document is left as it was, and the owner reviews the proposed changes.